Asana was used by a global media and entertainment company, not named in Anthropic's customer story on Asana, to streamline workflows for roadmapping and planning projects. The story reported that, thanks to Asana, the company improved C-Suite escalations, smoothed work handoffs, and automated request routing to the right projects and processes.